**Pulled the plug on a Claude batch that was well underway. Anything worth salvaging, or should I resubmit all of it?**

Check before resubmitting. A canceled batch in Claude's Message Batches API ends up with `processing_status` set to `ended`, and it might contain partial results for the requests processed before cancellation. To learn when cancellation is finalized, poll just as you would for normal completion. In Python:

```python
import time
import anthropic

client = anthropic.Anthropic()
batch_id = "msgbatch_01HkcTjaV5uDC8jWR4ZsDV8d"

while client.messages.batches.retrieve(batch_id).processing_status != "ended":
    time.sleep(60)

for result in client.messages.batches.results(batch_id):
    print(result.custom_id, result.result.type)
```

Results of type `succeeded` include a message. Those of type `canceled` never reached the model and aren't billed. Match results to requests by `custom_id`, since order can differ.